Zero Data Retention, abbreviated ZDR, is not available for the session event stream of Claude Managed Agents (beta): the feature is classed as not eligible. One exception exists, which is self-hosted Managed Agents under Legacy ZDR. Sessions in Managed Agents are stateful resources, and a session's transcript persists until you delete it.